**`notifications/events/terminated`**

`notifications/events/terminated` is the push-mode notification that tells a client its subscription has ended, in the Model Context Protocol Events extension (SEP-3415, created 2026-10-05). Its shape is:

```
{error: {code: integer, message: string, data?: object}, _meta: {"io.modelcontextprotocol/subscriptionId": string | integer}}
```

The shape is identical to that of `notifications/events/error`, but the meaning differs: it reports the end of the whole subscription, not the failure of a single event. On receiving it, the client SDK SHOULD remove the subscription and notify the application.